**Q: If my Claude Cowork session runs in the cloud, do I need to leave my computer on? And can I look in on it from somewhere else?**

Cowork sessions in the cloud keep running in the background, and you can open the session from any device to check its progress. Local sessions differ: they need the Claude Desktop app open throughout the task and may end if the app is closed or the computer goes to sleep. So if a cloud session seems to have stopped, open it and look at its progress. On Team and Enterprise plans, Cowork on the web and mobile needs **Cowork in the cloud**, which is off by default on Enterprise plans.